**Checking plugin versions and status without leaving a Claude Code session**

During an interactive terminal session, Claude Code can show the version, scope, and status of every plugin you installed from a marketplace, printed inline. To see only the disabled ones, for example, filter by state:

```text
/plugin ls --disabled
```

The `--enabled` flag filters the other way. An entry tagged `run /reload-plugins to apply` means the plugin's enable state is still waiting to take effect. The full command name is `/plugin list`, and `ls` is its alias.